Ingrid's end-of-session script uploads large log bundles. She has two worries: that a failed upload will mark a developer's successful session as broken, and that the upload needs about two minutes to finish.

Her script is the `post-session` lifecycle hook on a Claude Code self-hosted environment runner (public beta, Team and Enterprise plans), which runs after the Claude Code child exits and before workspace teardown. The first worry doesn't apply: the hook's exit status never affects the session outcome, and a failure is logged and ignored. Exiting non-zero is therefore how she gets the runner to log a failed upload.

The second worry is real. The runner waits only up to `--post-session-hook-timeout-sec`, 60 seconds by default, so she should start it with a larger value, such as `--post-session-hook-timeout-sec 180`. That wait applies on every session end, including runner shutdown.